`policy_categories` on a Safety Case holds values such as `cyber`, and that set of values isn't fixed. In the Safety Cases API, a beta part of Anthropic's Compliance API, Anthropic can add new `policy_categories` values, new `enforcement_action` types, new fields, and new kinds of Safety Notice (its messages about cases or an organization, classified by `kind.type`). Code that parses these responses should accept whatever it doesn't recognize instead of rejecting the record.